Rows whose `service_tier` is `priority` are dropped before Claude API per-token rates are calculated from Anthropic's Usage and Cost Analytics API. The reason is that their token cost reads zero, so dividing it by a token count gives no usable price. Since the calculation groups both `GET /v1/organizations/analytics/cost` and `GET /v1/organizations/analytics/usage` by `service_tier`, these rows are identifiable and can be removed, leaving the other tiers to be divided as usual.